**I've been poking around the Claude Financial Data Analyst quickstart and a colleague told me it runs on two different Claude models, a Haiku and a Sonnet. Is that right, and which versions?**

Your colleague is right. The README for the Claude Financial Data Analyst, the chat-based financial analysis app in Anthropic's claude-quickstarts repository, lists its "Intelligent Data Analysis" feature as powered by Claude and names two models for it: Claude Haiku 4.5 and Claude Sonnet 5.5. Those two versions supply the data analysis in this Next.js application, where users upload files, ask questions about their data and get charts back.